A support chatbot for a bicycle shop answers questions from a long repair guide. The Go developer behind it has uploaded the guide to Claude Platform successfully, but she does not know which value to save in her database so that tomorrow's conversations can point at the same document. She considered storing the filename.

The value to keep is the file's ID. With the Files API in the Anthropic Go SDK (`client.Files`, no beta header, SDK 1.65.0 or later), `client.Files.Upload` returns metadata, and its `ID` field is the `file_id` used to reference the file in subsequent message requests.

```go
f, _ := os.Open("./repair_guide.txt")
defer f.Close()

meta, err := client.Files.Upload(ctx, anthropic.FileUploadParams{
    File: anthropic.File(f, "repair_guide.txt", "text/plain"),
})
// meta.ID is the file_id
```

She stores `meta.ID` and supplies it as the `file_id` when a later message needs the guide.